While planning a family reunion, Ifeoma had Claude pull her cousins' replies from her Hotmail inbox and total the headcount. Reopening the conversation weeks later, she saw the text of those replies still there and wondered whether the messages had been moved out of her mailbox.

They weren't. She used Claude's Microsoft 365 connector with a personal Microsoft account, an option on Free, Pro, Max, and Ultra plans. With that connection, the original email and files stay in the person's Microsoft account. What Claude retrieves, however, becomes part of the chat. The retrieved text arrives as tool call results, meaning the output the connector's tools return to Claude, and tool call results in stored chats are retained.

Ifeoma's cousins' emails therefore remain in Hotmail, and the content Claude fetched from them also lives in that stored conversation.